Engineering manager Oluwaseun has to justify two weeks of refactoring to a skeptical director. Her team's agent sends every tool description to the model at the start of each chat, and the director wants a sense of scale before approving a change.

The change she is proposing is progressive discovery, a Model Context Protocol (MCP) client pattern in which the host application loads tool definitions into the model's context on demand instead of all at once. MCP's client best practices illustrate the gap with a side-by-side comparison. Loading all tools upfront consumes about 150,000 tokens on definitions alone, while progressive discovery uses about 2,000 tokens by loading only what the task requires. Oluwaseun should present those numbers as an illustration, not as a measurement of her own agent, and show beside them how many tokens her current definitions occupy.